An estimator who keeps the plant's scheduled CSV exports in a shared folder wonders whether setup will drop its own files in there, labour figures included.

Under the `onboarding` skill of the Claude for Manufacturing plugin, it must not: the export folder is never a place to write. The skill tells Claude to write the two files that `plant_setup.py find` names, and then the two pages. The plant profile goes to `profile_path`, where each commercial rate appears as its state only, with no number. The rate values go to a separate file at `rates_path`. All of this waits for the user's explicit yes to the draft.

The skill also covers the case where no location can be written to. Claude is then to say so, print both the profile and the rates, and stop.